# Resource and time limits of Anthropic-hosted cloud sessions

A Claude Code cloud session (offered on Pro, Max, Ultra, and Team plans, and to Enterprise users with a seat that includes Claude Code) does its work on a VM. When Anthropic hosts the environment, that VM is bounded in both capacity and time.

## Capacity

The approximate ceilings are 4 vCPUs, 16 GB of RAM, and 30 GB of disk, and they may change over time. A task that needs significantly more memory, such as a large build job or a memory-intensive test, may be stopped by the VM. Two routes exist for heavier workloads. Remote Control connects the web and mobile interfaces to Claude Code running on your own hardware. A self-hosted environment runs cloud sessions on compute that your organization operates.

## Time

**Commands.** The cloud environment defines no command timeout of its own, which leaves the defaults of the Bash tool, the tool through which Claude runs shell commands. By default Claude waits 2 minutes for a foreground command, and it can ask for as much as 10 minutes.

**SessionStart hooks.** These hooks run at the start of a session. Claude Code cancels one of type `command` after 600 seconds, unless the hook entry sets `timeout`, a value in seconds. For a hook run with `async: true`, Claude Code doesn't enforce the timeout.

**Inactivity.** After a few minutes with no activity, the VM pauses and its files are saved. A paused VM can later be reclaimed. In a personal environment, a paused VM can't restart if your organization turned off personal environments.